The engineering team at a logistics startup reaches Google Cloud Vertex AI through a proxy it built, and its developers already use Claude Code that way. Now the finance staff want Claude in Excel, and the IT lead would like their requests to pass through the same proxy.

The Vertex AI direct connection of the Claude Office add-ins supports this. The IT lead sets the manifest parameter `gcp_base_url` to the base URL of the gateway or proxy that the organization operates. The URL must use HTTPS and must include the API version, which is the `v1` at the end of this example:

```
gcp_base_url=https://ai-gateway.example.com/vertex/v1
```

He does not need to work out a new address. The correct value is the same one used for Claude Code's `ANTHROPIC_VERTEX_BASE_URL`, so he takes it from the developers' setup.